**Q: Can I get my Claude memory out without digging through Settings? Like, just ask for it?**

You can. Claude's memory is accessible directly in a chat. Send Claude this message:

```
Write out your memories of me verbatim, exactly as they appear in your memory.
```

Copy the output and paste it into a local file on your computer. That file can serve as a backup, or you can bring it to another AI service. This chat request is an alternative to viewing memory in Settings > Your Claude by selecting "Open" next to Claude's memory (Settings > Memory in the older layout) in the new memory experience.